**Server Card Hosting Checks in the MCP Inspector**

**Server Card Hosting Checks** is a per-check report in the MCP Inspector web client (since 2.21.0) on how a Server Card, the static JSON description of a remote MCP server, is served. It opens in two ways: **Run hosting checks** in the **Server Card** section of **Connection Info**, or **Check** on the split button of the import dialog. The report can also cover a domain's AI Catalog, which lists several cards, together with the first 20 cards in it. Any cards past the first 20 are reported as skipped.